**Q: My understanding of the mcp-tunnels stack is that cloudflared only handles the outbound link and a separate proxy does the TLS and routing. Have I got that split correct?**

That is the split. In the stack built by the mcp-tunnels plugin, the mcp-proxy container is Anthropic's proxy, and it has three jobs: it terminates inner TLS with a certificate that you control, it validates upstream IPs, and it routes by hostname. The cloudflared container is the tunnel agent. It connects outbound-only to the Anthropic tunnel edge, and it shares the proxy's network namespace instead of having its own.